A QA lead, Fatima, is investigating why an automated review reached an odd conclusion. Her saved Claude Code stream shows which tools a helper agent called and what came back, but nothing that the helper wrote or reasoned in between.

That is the default for `claude -p` with `stream-json` output: after a subagent run's first message, only its `tool_use` and `tool_result` blocks are emitted. The `--forward-subagent-text` flag, or the `CLAUDE_CODE_FORWARD_SUBAGENT_TEXT` environment variable, adds the run's text and thinking blocks, which lets Fatima reconstruct each run's transcript.

```bash
claude -p "Summarize this project" --output-format stream-json --verbose --include-partial-messages --forward-subagent-text
```

Either option is enough. For a forked skill (a skill that runs in a subagent) that Claude starts with the Skill tool from the main conversation, the text and thinking blocks require Claude Code v2.1.265 or later.